After a travel-itinerary startup limits its Claude Platform organization to two server ranges, a developer worries that its agent on Claude Managed Agents can no longer reach outside sites. Meanwhile, his laptop script that creates sessions has stopped working from home.

Both points follow from where IP allowlisting (beta) applies. It covers requests to these Claude Managed Agents endpoints: Agents, Sessions, Environments, Vaults, and Memory stores. That holds for calls made with an API key and for calls made with a Workload Identity Federation token. The home script calls the Sessions endpoint from an unlisted address, so it is rejected until it runs from a listed network or the address is added.

The agents themselves are outside its scope. The allowlist doesn't apply to any networking in the Claude Managed Agents runtime, so it neither blocks nor limits the itinerary agent's connections.